Encrypted data becomes unreadable to everyone once AWS KMS removes the key behind it, which happens when a deletion waiting period of between 7 and 30 days expires. For an Amazon S3 bucket serving as customer-owned storage in the Enterprise Frontier Safeguards (EFS) beta, prevent that by cancelling the scheduled deletion of the bucket's KMS key in time. Cancelling isn't enough alone: AWS keeps the key disabled, so enable it afterward.